**Getting a Windows app from startup to an authentication result with Zoom**

To obtain an authentication result from Zoom's Windows Meeting SDK, an app makes four calls in order and then waits. It runs `InitSDK`, then `CreateAuthService`, then `SetEvent` with an event listener, and finally `SDKAuth` with its JSON Web Token (JWT). While it processes Windows messages, the outcome arrives in `onAuthenticationReturn`. When proxy detection is needed, an optional step fits directly after `InitSDK`: the app registers a Network Connection Handler and waits for `onProxyDetectComplete()`. The Zoom plugin in Anthropic's `knowledge-work-plugins` repository documents this order as the flow sequence of its "Authentication Flow Pattern" guide.